The backend of a Zoom App is the developer's own server, labeled Express/Node.js in the architecture diagram of the partner-built Zoom plugin in Anthropic's knowledge-work-plugins repository. The diagram gives it four responsibilities: OAuth token exchange, REST API calls, business logic and token storage. The frontend, which is the web app running in the Zoom client's embedded browser, contacts this server with ordinary web requests. The diagram's example is:

```javascript
fetch('/api/data')
```